**Special values in `view_range` and `insert_line`**

`view_range` and `insert_line` are the line-based parameters of Claude's text editor tool (`str_replace_based_edit_tool`, Messages API), and each has one value with a meaning of its own. In `view_range`, which belongs to `view` and counts lines from 1, an end line of -1 reads to the end of the file. In `insert_line`, which belongs to `insert`, 0 stands for the beginning of the file. Two example `input` objects:

```json
{"command": "view", "path": "primes.py", "view_range": [24, -1]}
```

```json
{"command": "insert", "path": "primes.py", "insert_line": 0, "insert_text": "import math\n"}
```